Amara is writing the code that runs when someone closes their account on her company's language-practice app. The app registered each learner with the Claude platform so that requests could name who they were for, and she wants the closing routine to remove that registration too.

The User Profiles API on the Claude platform provides Delete User Profile for this. A user profile is the record that a platform creates for one of its end customers, and an end customer closing their account is an example of when to delete it.

```
DELETE /v1/user_profiles/{user_profile_id}
```

Amara replaces `{user_profile_id}` with the ID that her app received when it registered the learner through `POST /v1/user_profiles`. The path is the same one used to get or update a profile; the `DELETE` method is what removes it.